Wedding planners draft vendor emails with a scheduling app that calls Claude through Amazon Bedrock (bedrock-runtime). A large venue group asks to hold its safety data in a bucket of its own, and the app's developer wonders which models that leaves.

Enterprise Frontier Safeguards (EFS) is the feature for this. It lets a company's eligible customers use supported models while their safety data stays in a bucket that the company or the customer holds. On Amazon Bedrock (bedrock-runtime), EFS for customer traffic covers exactly three models: Claude Fable 5.2, Claude Fable 5.1 and Claude Fable 5. Claude Models on Google Cloud (Google managed) has the same three-model limit.

Both platforms offer it in beta through the Messages API. Each has its own setup steps, so the developer begins with the Amazon Bedrock ones. Offering EFS also requires Anthropic's approval.